An agent that must read screenshots during its sessions narrows the hosting decision to a short list. If base64-encoding every picture is acceptable, Amazon Bedrock qualifies. A team that wants to avoid the base64-only rule has three remaining choices: Claude Platform on AWS, Claude Models on Google Cloud (Anthropic managed), or the Claude API itself. Those four platforms are the ones listed for vision in Claude Managed Agents, and every Claude model is covered on each.